**Q: Suppose I ask CoCounsel Legal's research skill for something it isn't built for. Won't it recommend another tool and then try the research anyway?**

It is instructed not to. The `cocounsel-legal:deep-research` skill lists categories of request that Westlaw Deep Research does not fit, such as drafting legal documents or Terms and Connectors (boolean) searches. When a request falls into one of them, Claude is told to briefly explain that the skill isn't the right fit and point the user to the suggested alternative, for example CoCounsel for drafting. The skill then adds that once an alternative has been suggested, Claude should not attempt to use the Deep Research skill further for that task.